**How time limits are enforced in the Claude Code base action**

A developer who wants to know how time limits get applied when the base action of the anthropics/claude-code-action repository runs Claude Code in a GitHub workflow will find the answer in the project's CLAUDE.md. Timeouts are enforced by a wrapper built on a command, and that command is `timeout`. The file lists this detail next to the JSON execution log path and the strict TypeScript configuration.